Print shops use a greeting-card verse writer, and its developer asks which event to subscribe to so the team hears when Anthropic limits a shop or lifts the limit. No such event exists. Each shop is an end customer with a Claude Platform user profile, and Anthropic doesn't send webhook events when an enforcement action (a restriction or a ban) opens or ends on one.

Polling does the job. List the user profiles at regular intervals and compare each profile's `enforcement_status` and `enforcement_actions` with the values saved on the previous pass. A difference reveals an action that opened or ended.

Save the actions themselves if the team wants a past record, since an action leaves `enforcement_actions` once it ends. On Claude Platform on AWS, these fields don't always report actions.